Over 200 connectors were available for Claude by April 23, 2026, according to Anthropic's announcement on that date. They covered popular apps in four areas that Anthropic named: design, finance, productivity and health. That count had built up since July 2025, when Anthropic launched the Claude directory, the place where these app connections for Claude are listed.